**Briefing: JFrog's Official Claude Code Plugin**

**What it is.** JFrog makes an official plugin for Claude Code, listed in the Claude plugin marketplace. Its job is to connect Claude Code to the JFrog Platform for managing, securing and governing the software supply chain, and to supply agents with context for building secure, compliant software.

**How it is obtained.** One command installs it in Claude Code:

```
claude plugin install jfrog@claude-plugins-official
```

**How it connects.** The plugin integrates JFrog Platform Skills and MCP tools with simple authentication. In the words of JFrog's listing, it does so "while providing reliable, native access to the entire JFrog Platform."

**What it can do.** The key capabilities fall into four groups:

1. **Artifact checks.** The plugin offers vulnerability scanning, provenance verification and curation checks on artifacts.
2. **AI governance.** It covers governance of MCP tools and AI assets.
3. **Metadata.** It gives visibility into build and artifact metadata.
4. **Administration.** It handles project administration tasks, with repository creation and permission management as examples.

**What JFrog says it is for.** The listing states that connecting Claude Code to the JFrog Platform is meant to simplify platform administration and to put DevSecOps context (development, security and operations considered together) directly into agents' development process.